**Q: I administer Claude Enterprise, and our Claude Code runs with ZDR. We'd like to try covered models, but I'm nervous about changing production. Who can flip the setting, and is there a way to test first?**

The setting belongs to your Primary Owner. For Claude Code used through Claude Enterprise with zero data retention (ZDR), Anthropic is releasing controls in the admin console that let the Primary Owner change the retention setting directly. Retention is needed because covered models (Mythos-class models and similar ones that Anthropic designates) require prompts and outputs to be kept for 30 days.

If you would prefer to leave your production org alone for now, Anthropic can help you set up a separate sandbox org.